The beta header value `fast-mode-2026-02-01` is needed in Messages API requests for some Claude models and not for others, so code written for one model may need adjusting for another. Availability also shifts with the platform, whether that is Microsoft Foundry, the Claude API, or Claude Models on Google Cloud in its Google managed or Anthropic managed form. Both checks, platform support and header, come before sending a request in fast mode, Claude Platform's higher output speed.